**What are the memory sync knobs called in each SDK? I keep guessing wrong on names and units for the self-hosted Managed Agents worker.**

`EnvironmentWorker`, the SDK class that runs tools for self-hosted Claude Managed Agents sessions (beta), has two such options. One sets how often memory stores are synced, and the other controls whether local deletions reach the store.

| SDK | Sync interval | Unit | Delete propagation |
|---|---|---|---|
| Python | `memory_sync_interval` | seconds | `memory_sync_deletions` |
| TypeScript | `memorySyncIntervalMs` | milliseconds | `memorySyncDeletions` |
| Go | `MemorySyncInterval` | duration | `MemorySyncDeletions` |

Python takes them either in the `EnvironmentWorker` constructor or in the `client.beta.environments.work.worker()` factory. TypeScript reads them from the options object passed to the worker, and Go reads them from `environments.EnvironmentWorkerOptions`.